A setup token is what you supply to setup when replacing the certificate authority (CA) that setup created for a Claude Enterprise MCP tunnel. An Owner creates it under **Setup tokens**, and on Helm it's held in the `tunnel-setup` Secret. Keep the token until the tunnel passes its tool-call test. Then have an Owner revoke each setup token that you got for this replacement, unless it's already revoked, and on Helm delete any `tunnel-setup` Secret.